Sending `null` for every setting that a repository's configuration omits can make a Slack channel update fail with `400`, and the Claude Tag API (beta, for Claude Enterprise organizations only) stores none of the settings when it rejects one. One cause is an attempt to clear the stored value that governs how Claude takes part in the channel. That value is the reply mode. A sync should include it only when the configuration declares one and omit it in every other case.